**I'm on KDE Plasma and KDE Wallet works fine, yet Claude Desktop says "Your sign-in won't be saved on this device". I have GNOME Keyring installed too, so surely I'm covered twice over?**

Having both is the problem. KDE Wallet comes with the Plasma desktop, and when GNOME Keyring is also installed, the two keyrings conflict. Claude Desktop on Linux (beta), which stores your sign-in in the desktop's keyring, can then show that notice even though KDE Wallet works.

Remove the extra keyring:

```bash
sudo apt remove gnome-keyring
```

Restart your computer afterward. Then open the Claude desktop app and sign in, quit it, and launch it again to confirm that you're still signed in.